# Design Note: Branches and Aggregator in a Parallel Claude Workflow

**Context**

This note describes a material designer application. Users upload an image of a part, and Claude recommends whether to make it from metal, polymer, ceramic, composite, elastomer or wood. Rather than posing that choice in one prompt, the application follows a parallelization workflow with two kinds of request: branches and an aggregator.

**Branches**

A branch is one sub-task. Each receives the uploaded image and evaluates the part for a single material type, and all branches run in parallel. A branch prompt lists the criteria relevant to its material, which may include temperature resistance, manufacturing constraints or strength requirements.

Uniformity among branches is not required. Any branch may have its own specialized prompt, a different set of tools, or a unique approach shaped to what it has to determine.

**Aggregator**

The aggregator is the final request to Claude.

- *When it runs:* once all the individual branch results have been received.
- *What it is given:* all of the specialized analyses.
- *What it is asked:* to compare those analyses and make a final recommendation.

Its task is narrower than the original question. Since the branches have produced detailed evaluations, Claude need not start the comparison from nothing. It can concentrate on weighing the results in front of it and picking out the option that looks most promising.

**Extending the design**

Supporting another material type, or adding new criteria, does not complicate the existing sub-tasks. A new material is handled by a further branch with its own prompt, and its analysis joins the others in the aggregator request. This scalability is one reason to prefer the pattern over a single prompt that grows with every option.